`federation_rule` is the `type` of the object returned with HTTP 200 when `POST /v1/organizations/federation_rules`, the Claude API's beta Create Federation Rule endpoint, succeeds. The object contains `id`, `name`, `description`, `issuer_id`, `issuer_name`, `match`, `target`, `oauth_scope`, `token_lifetime_seconds`, `applies_to_all_workspaces`, `workspace_id`, `workspace_ids` and `attributes`. It also holds the timestamps `created_at`, `updated_at` and `archived_at`, paired with `created_by_actor_id`, `updated_by_actor_id` and `archived_by_actor_id`. The `attributes` field is not yet supported and is always null.